**Checking how a web fetch went (Python Agent SDK)**

An application built on the Claude Agent SDK for Python can learn the HTTP status, size and timing of a page fetch from the output dict of the `WebFetch` tool. The numeric HTTP response code is under `code`, and its text form is under `codeText`. Content size, measured in bytes, appears in `bytes`, while the milliseconds spent fetching and processing the content appear in `durationMs`. The address that was fetched comes back as `url`. The answer to the prompt, or else the page text, is found in `result`.

```python
# output is the WebFetch output dict
print(output["url"], output["code"], output["codeText"])
print(output["bytes"], output["durationMs"])
print(output["result"])
```